**Does a Claude API compliance review case contain the flagged messages themselves?**

*I assumed that pulling a review case would give me the full text of whatever Anthropic flagged, so I could read it straight from the response. Am I right?*

No, the text isn't there. A compliance review case, returned as a `BetaComplianceReviewCase` object by the Claude API's beta Get Review Case endpoint (`GET /v1/compliance/review/cases/{case_id}`), is a record of an organization's messages that Anthropic flagged and sent to the organization to review. It identifies those messages by ID only and doesn't include their content. Expect the case to tell you which messages are involved, and don't write code that looks for message text in that object.